`outbound_calling/countries_regions` is a Zoom Phone API path that appears at four levels: account, site, user and common area. Wherever it appears, it has two operations. GET gets the outbound calling countries and regions for that level, and PATCH updates them. At the site level, for example, the Zoom plugin's Phone endpoint inventory in Anthropic's knowledge-work-plugins repository lists this pair:

```
GET   /phone/sites/{siteId}/outbound_calling/countries_regions
PATCH /phone/sites/{siteId}/outbound_calling/countries_regions
```